**When the bill arrives for Claude Mythos 5.2, whose token math is it using?**

*I'd assumed the higher counts were only a quirk of the counting endpoint and that charges stayed on the old scale.*

That assumption is wrong. Reported usage and billing on Claude Mythos 5.2 reflect the counts of its own tokenizer, the one introduced with Claude Opus 4.7. The same holds for Claude Mythos 5 and 5.1 and for Claude Fable 5, 5.1 and 5.2. Under that tokenizer, a prompt comes out roughly 30 percent larger than on models before Claude Opus 4.7, and how much larger depends on the content. To see the quantity ahead of time, call the token counting endpoint with `claude-mythos-5-2` as the `model` and read the estimated `input_tokens`.